**Signals that can mislead an EFS operator**

Some reassuring observations in an Enterprise Frontier Safeguards (EFS) deployment prove less than they seem to. EFS is in beta and writes Sealed Safety Data, meaning encrypted prompts, responses and model reasoning, to a bucket that the customer owns.

| What you observe | Why it isn't proof |
| --- | --- |
| Requests still succeed after a customer-managed key was revoked or disabled. | On Claude Platform, if the key had already taken effect, requests can succeed for up to an hour. After that, requests to the workspace fail until you recover. |
| The Claude Console accepted a different bucket under **Safety Case and Transcript storage** than under **Sealed Safety Data storage**. | The save can succeed while the bucket receives no Transcripts (readable copies of prompts and responses) or Safety Cases. A workspace that uses both settings should have the same bucket selected in each. |
| Access Transparency shows nothing about data in your bucket. | The feature records access by Anthropic personnel for everything it covers, and on Claude Platform it has no record for data in customer-owned storage. On Claude Platform on AWS, it also turns on per workspace, so check the workspace in question. |
| Everything in a bucket you've stopped using is past the retention period. | Expired data doesn't clear you to remove Anthropic's access. Delete the storage destination if you can. If you can't, speak to your Anthropic account team first. |

The last row has a further consequence. Customer-owned storage is a requirement of EFS, so a workspace that no longer uses its bucket is no longer on EFS.